**Q: Message threads in the Anthropic PHP SDK: which version, and were they beta?**

Support for message threads arrived in version 0.43.0 of the Anthropic PHP SDK, released on 2026-08-20, and it shipped as a beta feature.

Two other beta changes came in the same release. Beta message responses gained a field named `input_transformations`, and the SDK began defaulting to the `user-profiles-2026-08-18` beta. Both areas changed again afterward: version 0.48.0 (2026-09-10) added the `user-profiles-2026-09-04` beta value, and version 0.49.0 (2026-09-15) added `thinking_mismatch_allowed` entries to `input_transformations`, still in beta. A project pinned to a release earlier than 0.43.0 predates SDK support for message threads.